A dashboard at a media company shows dozens of Claude sign-ins as "no second step", and Omar, who maintains it, suspects that the number is inflated. His code treats every empty value as if the person skipped the second factor.

The data comes from `mfa_method` on the `magic_link_login_succeeded` activity in Anthropic's Compliance API feed (`GET /v1/compliance/activities`). It gives the second authentication factor performed during the login: "not_used", "unspecified" or null. Null means that the second-factor status is not recorded on this event. That happens, for example, when authentication was delegated to an external identity provider whose second factor Anthropic cannot see, or when the multi-factor step of a multistep login is reported on another activity. The field may also be absent on activities recorded before it was introduced.

Omar should count null and absent values separately from "not_used".